**Q: Token counting API vs. the `usage` field on the Claude API. Same thing? Which do I look at?**

They are two separate places where the Claude API reports tokens. The token counting API is its own feature, with usage and examples at `https://platform.claude.com/docs/en/build-with-claude/token-counting.md`. The `usage` object is part of the response you get back from Create a Message, and it includes cache token counts and thinking token counts. If you already have a response in hand and want its numbers, such as the cache or thinking figures, read `usage`. Its fields are in the Create a Message reference, `https://platform.claude.com/docs/en/api/messages/create.md`. If you want to call an API for a token count, use the token counting API.